A postdoc new to checkpoint biology needs to decide where on the target protein a designed binder should land. He would also like a molecule known to bind there, to check that his screen recognises a real partner.

One structure serves both needs in the Binder Gauntlet sample, part of Anthropic's life-sciences repository. PDB entry 4ZQK is an X-ray structure at 2.45 Å of human PD-1 in complex with human PD-L1. Its PD-L1 chain covers the design construct, the IgV domain at residues 18–132, with UniProt numbering. The sample uses the entry to choose the site, which is the PD-1 footprint: the surface that the receptor covers. The PD-1 chain of the same entry becomes the natural-partner positive control. The fetch script saves the file as `target/4ZQK.cif`.